Volunteers at community theaters use a grant-writing assistant that recently switched from Claude Fable 5 to Claude Fable 5.1. They like that the drafts have few clichés, but they say some passages are hard going: long sentences in thick blocks.

Both observations match how the model writes. Claude Fable 5.1 uses few stock phrases and little unexplained jargon, yet in some cases its prose is denser than Claude Fable 5's, with longer sentences and fewer paragraph breaks.

An instruction that defines the anti-pattern helps. The anti-pattern is called mannered prose: metaphor and flourish standing in for direct statement. The preferred place for the instruction is a user message, so the developer can attach it to each drafting request. The system prompt also works. A full paragraph defining the term is one option, and this short version tends to work as well:

```text
Please remove all mannered prose.
```